The Pendo connector for Claude, which brings product analytics and behavioral data from Pendo to AI environments, provides eleven tools. Its Claude marketplace listing names them in this order:

- `accountMetadataSchema`
- `accountQuery`
- `activityQuery`
- `guideMetrics`
- `list_all_applications`
- `pes`
- `searchEntities`
- `segmentList`
- `sessionReplayList`
- `visitorMetadataSchema`
- `visitorQuery`

Among these names, `list_all_applications` is the only one written with underscores, and `pes` is the shortest.